**Q: If someone requests a live transcript anonymously, the Zoom plugin's Windows example leaves their user ID out of the log line, right?**

Right. The host receives `onRequestForLiveTranscriptReceived` when someone requests transcription, and the method takes two arguments, `unsigned int requester_id` and `bool bAnonymous`. In the Zoom plugin's Windows Meeting SDK captions example (anthropics/knowledge-work-plugins repository), the handler logs who asked for the live transcript. When `bAnonymous` is true it prints "(anonymous)" in place of the requester's ID, and otherwise it prints `requester_id` converted with `std::to_string`.

```cpp
void ClosedCaptionControllerEventListener::onRequestForLiveTranscriptReceived(
    unsigned int requester_id,
    bool bAnonymous
) {
    std::cout << "Live transcript requested by user "
              << (bAnonymous ? "(anonymous)" : std::to_string(requester_id))
              << std::endl;
}
```